**How many models have classifier refusals in Managed Agents on the Claude API, and which ones?**

Nine, and the status is Beta: Claude Fable 5.2, Claude Fable 5.1, Claude Fable 5, Claude Opus 5.6, Claude Opus 5.5, Claude Opus 5, Claude Sonnet 5.6, Claude Sonnet 5.5 and Claude Haiku 5.5.

An easy way to remember the set is to start from the twelve models listed for the Messages API on the Claude API, where the status is Available, and remove Claude Mythos 5.2, Claude Mythos 5.1 and Claude Mythos 5.

A classifier refusal occurs when a safety check declines a request. In Managed Agents it ends the agent's turn and the session goes idle, so look for the type `refusal` in the idle event's `stop_reason` or `stop_details`.